**Checking that a machine picked up the gateway address**

To find out whether Claude Code on a developer's machine is pointed at the organization's LLM gateway, look for the gateway address in a base URL line; `Anthropic base URL` is one label it can carry. A missing line indicates that the configuration didn't get to the machine. For organizations using managed distribution there is a second signal, managed settings being listed under `Setting sources`. Both lines are on the **Status** tab, which the `/status` command provides.